**Q: Claude Managed Agents, Ruby SDK: should I bail out of the stream when an error event comes in?**

No. After a `:"session.error"` event, work in the session can remain open, so log the problem and go on reading. The event that calls for an unconditional exit is `:"session.status_terminated"`.

```ruby
client.beta.sessions.events.stream_events(session.id).each do |event|
  case event.type
  in :"session.error"
    puts "[Error: #{event.error&.message || "unknown"}]"
  in :"session.status_terminated"
    break
  else
    # handle other event types
  end
end
```

The expression `event.error&.message || "unknown"` uses safe navigation, so the log line falls back to `"unknown"` if no error message is available. A complete loop also leaves on `:"session.status_idle"`, except when `event.stop_reason.type` is `:requires_action`.